**What did keep-alive requests save on Claude Sonnet 5.5 compared with simply buying the 1-hour cache?**

It depends on how many turns are paused. A keep-alive is an extra request sent during idle time to refresh the 5-minute prompt cache; Anthropic sent them with `max_tokens: 1` in its 20-issue triage benchmark. Against the 1-hour setting on Claude Sonnet 5.5:

| Pause pattern | Keep-alive cost |
| --- | --- |
| 5% of turns paused | 16% less on average (13% to 20% less) |
| 10% of turns paused | 8% less on average (3% to 10% less) |
| 6 minutes or more before every turn | More |

In the 5% and 10% cases the pauses ran 6 to 32 minutes. The saving applies to occasional pauses and reverses when every turn follows a long one.